The Claude Enterprise seat is the single seat type that replaces the Standard and Premium seats on Claude Enterprise plans, both of which Anthropic is retiring. Usage on this seat is billed at API sticker price. Anthropic carries out the migration to the new seat structure manually, so an organization's admins do not have to take any action to trigger the switch.